The `model` field of a Create Agent request (`POST /v1/agents`, in the Claude API's Managed Agents beta) accepts two forms. One is a plain model string such as `claude-opus-5-5`. The other is a configuration object, which names the model in `id` and sets its `effort` and `speed` alongside it.

```json
"model": {
  "id": "claude-opus-5-5",
  "effort": "high",
  "speed": "standard"
}
```